**A load balancer that forwards everything**

An auction site's platform engineer runs the server for self-hosted Claude Managed Agents from her own deployment scripts, behind a load balancer that forwards every open port. She is about to add a proxy between the agent's sandboxes and the internet.

That optional proxy is the egress gateway. Turning it on involves a separate listener on the server, off by default, whose default is port 8410 on every interface. The listener asks for the gateway's key, but it speaks plain HTTP, and its answers carry stored credential values.

The Compose stack and the server Helm chart already let only the gateway reach this listener. Her custom setup uses neither, so the restriction is her job: she takes port 8410 out of the load balancer's forwarding and allows connections to it from the egress gateway alone.